**Why string matching between answer and quote fails**

A test asserting that the reply sentence equals its quoted evidence will break. Given a setup guide as a `search_result` in the Claude Messages API, `claude-opus-5-6` may turn "3) Install our SDK" into "install the SDK" and skip lines it does not need. The evidence stays verbatim and complete, since a citation covers entire text blocks and never a fragment of one. That unabridged copy is the `cited_text` field of the `search_result_location` citation.